**Skeleton for handling Managed Agents stream events in Python?**

*Just want to print the reply and exit at the right moment. Self-hosted server.*

Match on `event.type`. With `stream` opened by `client.beta.sessions.events.stream(session_id)` on your self-hosted Claude Managed Agents server:

```python
for event in stream:
    match event.type:
        case "agent.message":
            for block in event.content:
                if block.type == "text":
                    print(block.text, end="")
        case "session.status_idle":
            if event.stop_reason.type != "requires_action":
                break
        case "session.status_terminated":
            break
```

Termination always ends the loop, but idle needs the extra check. A `requires_action` stop reason means that the session has paused for a tool call. If it's a custom tool call or a request to confirm a tool call, only your code can answer it, and this skeleton doesn't. If the session is waiting for a worker to run a tool like `bash`, keep the stream open. The loop also doesn't reconnect.